A cache miss that appears after going from the Excel Skill alone (`[xlsx]`) to Excel plus PowerPoint (`[xlsx, pptx]`) has a direct cause: Agent Skills are rendered into Claude's system prompt, so a different set means a different prefix. Repeating the same set gives a hit. For the best prompt caching results on the Claude API, send the same Skills in the same order in the `container` parameter of every Messages request.